**Q: To get the second page of my file list from the Claude API, I just send `?page=2`, right?**

No. List Files (`GET /v1/files`) in the Claude API's beta Files API uses cursors, not page numbers. Each response can carry a `next_page` value, an opaque string that marks where the listing left off. Copy that string unchanged into the `page` query parameter of your next request. Cursors start with the prefix `page_`, and since they are opaque, you shouldn't build them yourself. Keep repeating until `next_page` is null, which signals that there are no more results. Here `$NEXT_PAGE` holds the cursor from the previous response:

```bash
curl "https://api.anthropic.com/v1/files?page=$NEXT_PAGE" \
    -H 'anthropic-version: 2026-10-21' \
    -H "Authorization: Bearer $ANTHROPIC_API_KEY"
```

The `page` parameter can't be used together with `ids[]`.